**`ENABLE_TOOL_SEARCH`: unset, `true`, and `false`**

`ENABLE_TOOL_SEARCH` is the Claude Code environment variable that controls MCP tool search. Left unset, it defers all MCP tools and loads them on demand. `true` also defers them and has the same fallbacks: tools load upfront on models earlier than Claude Opus 4 and Sonnet 4, on Google Cloud Agent Platform models earlier than Opus 4.5, Sonnet 4.5, and Haiku 4.5, and on Microsoft Foundry deployments hosted on Azure. `false` loads every MCP tool upfront with no deferral.

```bash
ENABLE_TOOL_SEARCH=false claude
```